**Q: My code treats an empty `revoked_connection_ids` as "all clean." Any hole in that logic?**

One. The Claude API unlink endpoint for Linked billing, `POST /v1/user_profiles/{id}/unlink`, returns `revoked_connection_ids`, and the list is empty when no connection was active. But a `200` with an empty list can also come from a repeat sent more than a day after a `503`. That late repeat doesn't revoke what's left of the connections the failed request ended, so they can keep OAuth tokens or billing access.

If a `503` came first, send a revocation request to `auth.claude.com` for each `connection_id` you had stored before the failure. This behavior is part of Claude Platform OAuth, a beta that can change and might not suit production use.